**Proving that a new key is accepted**

Amara, a site reliability engineer, has just saved a fresh credential on the VM that her team's Claude Code runners connect through. The save script reported success, but she wants evidence that the credential works before she retires the old one.

Claude Code's self-hosted Agent Proxy includes a health check command, `doctor`, that tests the Agent Proxy key. On the proxy's VM, Amara runs it as the proxy's account:

```bash
sudo -u agent-proxy -H /var/lib/agent-proxy/.local/bin/claude self-hosted-agent-proxy doctor --key-file /etc/agent-proxy/agent-proxy-key
```

She reads the `API:` line of the output. It must end in `answered and took the agent proxy key`. With that ending confirmed, she can revoke the old key in a planned replacement. If the line says anything else, she leaves the old key active and looks up the message among the Agent Proxy's errors.